`enforceAnthropicSignIn`, when set, makes Claude Code refuse a `claude` process that a hook, MCP server, or credential helper starts with `--bare` or with another configuration directory, on a computer where a signed-in developer follows the Enterprise Admin Console. Without that setting, such a process runs and sends its requests to the address that the managed settings, the project's settings, or the developer set. If none of them set one, it uses the Anthropic API or the cloud provider's default address.